**When users want the plan first or a fuller answer**

People watching a coding agent may see tool calls start with no stated plan, and someone doing legal review may, rarely, get text too brief for the job. Both are traits of Claude Opus 5.6, whose writing is tighter than Claude Opus 5.5's. Each has a prompt-level remedy, best introduced in a new conversation: request progress updates for the first case and full detail for the second.